A perfect price loses if the submission is non-compliant, which is why Claude's review of a request for proposal (RFP) response puts a compliance check immediately under the total. In a made-up county HVAC maintenance example, the umbrella insurance, the license and three references are ticked off, prevailing wage is flagged for the owner to confirm, and the due date, submission method and page limit are noted. This RFP variant comes from the output template of the proposal-builder skill in Anthropic's Small Business plugin.